A platform engineer at a logistics company keeps all of her team's infrastructure in Terraform files. Her team now runs agents that need credentials while they work, and she wants the place that holds those credentials defined in code alongside everything else.

The Anthropic Terraform provider has a resource for this, `anthropic_beta_vault`. It manages a vault, which stores credentials for use by agents during sessions. The provider as a whole manages an Anthropic organization and its Claude Managed Agents resources as code.

She installs the provider by setting `source = "anthropics/anthropic"` in her configuration and running `terraform init`. That address is the only official one, and a provider installed from any other address could read her Anthropic credentials. The provider is in public beta, so breaking changes may later require updates to her configuration.